Customers of a budgeting app have started complaining that they hear from it too often. Lena, the product manager, still needs messages that get new users started and keep existing ones returning, so she wants a plan across all channels that does this without wearing people out.

The `knock-product-messaging-strategy` skill in the Knock plugin for Claude is aimed at that balance. It is for designing a cross-channel product messaging system that drives activation, engagement and retention while controlling fatigue, which in Lena's case means users tiring of too many messages. Its uses include planning lifecycle messaging and auditing notification strategy. Both apply to her: an audit looks at the strategy her app follows now, and lifecycle planning covers the messages users should receive at each stage. The skill comes with the Knock plugin, listed in the Claude plugin marketplace on claude.com.